Two questions to Claude Opus 5.6, with the second request uploading only the new message, take three steps in Python: configure, send, send again. The configuration step contacts nothing. The opening message makes the Claude Messages API create a message thread (beta; a short-lived server-side conversation), and the follow-up continues it. Text comes from the reply's `content` blocks of type `"text"`. Per-turn caching through `cache_control` is optional. The helper is `client.beta.messages.thread`, available from `anthropic` 2.2.0.

```python
import anthropic

client = anthropic.Anthropic()
thread = client.beta.messages.thread(  # no request yet
    model="claude-opus-5-6",
    max_tokens=16000,
    cache_control={"type": "ephemeral"},  # optional
    system="You are a cooking tutor.",
    unsupported_request_behavior="continue_unthreaded",
)
thread.send({"role": "user", "content": "I am making risotto."})  # creates
reply = thread.send({"role": "user", "content": "Which rice works best?"})  # continues
print([block.text for block in reply.content if block.type == "text"])
```